**Code review: a listener for archived mail**

*Project: the email-agent demo in anthropics/claude-agent-sdk-demos, written in TypeScript. A listener is a script that exports a `config` and a `handler` and runs when its event fires.*

The submitted handler belongs to a config with `event: "email_archived"`, and its stated goal is to log important mail that gets archived.

```typescript
export async function handler(email: Email, context: ListenerContext): Promise<void> {
  await context.notify(`Archived important email: ${email.subject}`, {
    priority: "low"
  });
}
```

**Signature: approved.** The `email_archived` event fires when an email is archived and passes an `Email` object plus a `ListenerContext`, which is what these parameters declare.

**Missing filter: change requested.** As written, every archived message is reported as important. The config selects the event and says nothing about senders or subjects, so the demo's listeners do their filtering in the handler. They test a field such as `email.from` or a lowercased `email.subject` and return early on a mismatch. The demo's own `track_archived` listener puts this line ahead of its low-priority notification:

```typescript
if (!email.from.includes("important-sender.com")) return;
```

**Matching several senders: suggestion.** If the list grows, borrow from `starred_follow_up`, the example for `email_starred`. That event fires when an email is starred, and it also delivers an `Email` and a `ListenerContext`. The example lowercases the address once and accepts either of two words:

```typescript
const from = email.from.toLowerCase();
if (!from.includes("boss") && !from.includes("client")) return;

await context.notify(`Starred important email from ${email.from}`, { priority: "high" });
```

Keep `priority: "low"` in the archive listener, which matches `track_archived`.